An outdoor gear shop's order system will not be connected until next quarter, so Keith wants the first release of its assistant to leave customer care out, without deleting those files and hunting for them later.

Projects built on `anthropics/commerce-agents` have a parking place for this. Each role has five flows, kept in its `skills/` directory, and the v1 index is the set active at launch. The commerce-builder plugin's `/scaffold-commerce-agent` command parks flows outside that index under `skills/_staged/`. The arrangement works because `load_skills`, in `commerce-common/commerce_common/skills.py`, reads only the direct children of the skills directory, so a flow one level deeper is not loaded. Customer-care needs orders and policy content, so it stays parked for now. Once those systems are wired, Keith runs `/add-commerce-flow`, which moves the flow back up.